Delete project will not proceed while a blocking session exists in the project. For a project in claude.ai's new projects experience, this Compliance API endpoint (Claude Enterprise only) answers with 409 Conflict and removes nothing. The session of a thread connected to the project owner's computer is one example of a blocking session. It is an example only, so other sessions can block the call as well.